Totals at a small hair salon never seem to agree. The owner adds up the week's sales from her Square terminal and her Stripe booking page, then finds every bank deposit in QuickBooks is a little smaller than she expected.

She is comparing gross sales with net deposits. The month-end-prep skill in Anthropic's Small Business plugin notes in its settlements reference that both Square and Stripe deduct their fees before paying out. The payout figure is therefore already net: Square's `amount_money.amount` and Stripe's `amount` are each the net payout in cents. The reference says to compare these amounts with the net bank deposit in QuickBooks, not with the gross sale total. Once the salon owner matches payout amounts to deposits instead of sales totals, the fees stop appearing as a shortfall.